**Code execution on Microsoft Foundry or Google Cloud**

*A colleague insists Claude's sandboxed code tool is missing once you go through a cloud provider. True for Foundry and Google Cloud?*

Your colleague is mistaken about these offerings. The code execution tool is available through the Messages API, for all models, on four platforms:

- Claude API
- Claude Platform on AWS
- Claude Models on Google Cloud (Anthropic managed)
- Microsoft Foundry (hosted on Anthropic)

The qualifiers in parentheses are part of the names, so check that your deployment is the Anthropic-managed or Anthropic-hosted one. There is also a model exception within the tool: on Claude Haiku 4.5, programmatic tool calling and REPL state persistence aren't available, so the newer tool versions behave like `code_execution_20250825`.